The link preview for a public Claude profile is what can appear when someone shares the profile's link. It can show the owner's name, username, view and artifact counts, and up to two of their artifacts. An avatar the owner chose can appear in it, but a photo they uploaded can't. Other apps may keep that preview after the owner changes the profile or makes it private. Claude profiles are in beta on Ultra plans.